"We ingest everything, so are we done?" asks the platform lead at a freight-tracking company. Her nightly-built log shipper reads the full Compliance API Activity Feed for the company's Claude organization, and auditors inside the company now want attestation changes in the same dashboard. An attestation is a person's recorded statement about a security control, which is one recommended setting or practice.

Reading the unfiltered feed means Security posture activities (`org_security_control_attestation_updated`) are already delivered, but two things need checking.

First, unrecognized values: the handler has to pass through any `type` or field value it does not recognize.

Second, late activities: these activities can become queryable after the feed's usual 1-minute indexing lag, carrying a `created_at` already in the past. A shipper that asks only for newer activities misses them. She should add a 4-hour look-back re-read on every run and a 15-day re-read once a day, deduplicating on `id`.